An account-wide change is easy to read as covering everything. An engineer at a shipping-container inspection report writer read it that way after telling Amazon Bedrock's `bedrock-mantle` endpoint to block Claude models that store requests. The AWS account holds several projects, and two carry a retention setting from an earlier experiment.

Those two didn't follow the change. On `bedrock-mantle`, a retention mode set on a project overrides the account's mode. Zero data retention (ZDR) setup therefore has a second part: once the account is at `none`, go through the projects and change each one that has its own mode.

Some projects need the Anthropic account team instead. If one serves Claude Fable, leave its mode, because `none` can block that model, and contact the team. If one was set up for Enterprise Frontier Safeguards, ask the team before changing it. All of this applies only in accounts that have ZDR.